Not every difference between Claude Haiku 4.5 and Claude Haiku 5.5 demands a code edit. Some are pure additions that a migrating application can leave alone. One example is a tool for browser use, which becomes available with the newer model and asks nothing of code that already exists. On Claude Platform it is called the browser use tool, and it is new on Claude Haiku 5.5 compared with Claude Haiku 4.5.